# Code review: agent and session setup for Claude Managed Agents in Java

A pull request sets up an issue-triage agent on Claude Managed Agents (beta) with the Anthropic Java SDK. The agent already declares an MCP server (an external tool server) named `github` and adds its MCP toolset. The review covers the built-in toolset and the session.

```java
var builtIn = BetaManagedAgentsAgentToolset20260401Params.builder()
    .defaultConfig(BetaManagedAgentsAgentToolsetDefaultConfigParams.builder()
        .permissionPolicy(BetaManagedAgentsAutoPolicy.builder().build())
        .build())
    .addConfig(BetaManagedAgentsWebFetchToolConfigParams.builder().enabled(false).build())
    .build();

var session = client.beta().sessions().create(SessionCreateParams.builder()
    .agent(agent.id())
    .environmentId(environment.id())
    .asyncTools(BetaManagedAgentsSessionAsyncToolsEnabledParams.builder().build())
    .build());
```

**Approved: permission policy.** One agent can hold both the built-in toolset and an MCP toolset, each passed to `addTool`. Setting `BetaManagedAgentsAutoPolicy` inside `defaultConfig` is the correct way to choose it as the built-in toolset's default policy.

**Change requested: web search.** The job as described does not need the web, and each web tool has its own config class. The code disables fetch only, so add:

```java
.addConfig(BetaManagedAgentsWebSearchToolConfigParams.builder().enabled(false).build())
```

**Change requested: credentials.** An MCP server declaration carries no auth. Credentials for the server's URL belong in a vault, which the session attaches, and this session attaches none. Add `.addVaultId(vault.id())` to the session builder.

**Suggestion: agent version.** Passing `agent.id()` is valid. To reference one particular version, switch to the typed form:

```java
.agent(BetaManagedAgentsAgentParams.builder()
    .id(agent.id())
    .version(agent.version())
    .build())
```

**Suggestion: environment lookup.** The setup script can fetch a known environment with `client.beta().environments().retrieve(environment.id())`, or see which environments exist with `client.beta().environments().list()`.